A leaked key in Claude for Government can be shut off by Anthropic, whether it came from the tenant admin portal or the organization admin portal. On the customer's side, revoking an organization's admin API key doesn't depend on who created it. Three roles can revoke any key that the organization holds: tenant administrator, Primary Owner, and Owner.